Fatima runs platform engineering and wants a guarantee that automated coding jobs never push straight to `main`. A line in the prompt feels too weak to her.

For Claude Code cloud scheduled tasks (research preview), the way to control which branches a run can push to is branch protection rules or rulesets on GitHub. Which identity those rules are checked against depends on where the run executes. For runs on Anthropic-managed infrastructure, and for self-hosted runs that push through Anthropic's git proxy, GitHub applies the rules to the GitHub access the user connected. A rule which that access can bypass does not block the run's push. A self-hosted run that pushes with git credentials provided by the deployment is checked against those credentials instead.

Fatima protects `main` on GitHub and then confirms that the connected GitHub access cannot bypass the rule.